**Briefing: access and safeguards in the agri-mcp.tcit.cl connector**

*Subject.* agri-mcp.tcit.cl connects Claude to AGRI, a cloud platform for farm management. Because the connector can change records as well as read them, its access rules are worth knowing before use.

*Who can use it.* The connector works only for someone who has an AGRI account.

*Whose authority applies.* Claude's actions carry the permissions of the user who is connected, and they are scoped to that user's tenant. This holds for tools that alter or approve existing work, such as `agri_adjust_inventory` for stock adjustments, `agri_authorize_purchase_order` for purchase order authorization and `agri_confirm_tasks` for task confirmation. When Claude authorizes a purchase order, for example, it does so under the connected user's permissions.

*How tools are labeled.* Two markings are applied. Tools that read data are marked read-only. Tools that delete data are marked destructive, so that Claude asks before making irreversible changes.

*Which delete tools are listed.* The connector's marketplace listing includes these four:

- `agri_delete_application_orders`
- `agri_delete_goods_issues`
- `agri_delete_goods_receipts`
- `agri_delete_harvest_tags`

As delete tools, all four fall under the destructive marking. A user who asks Claude to remove a harvest tag or a goods receipt should therefore expect to be asked before the record is deleted.